During a remote panel, a broadcast technician wants to pull one speaker's camera feed, then add a second speaker beside it. After he requests the second feed, the first one is gone.

This is a stated constraint in the RTMS lifecycle guide of the partner-built Zoom plugin (anthropics/knowledge-work-plugins). RTMS streams Zoom media, and a single participant's video is chosen by sending `msg_type: 28`, VIDEO_SUBSCRIPTION_REQ, on the signaling WebSocket with `user_id`, `subscribe: true` and a `timestamp`. Only one participant stream can be active at a time, and the newest successful subscription replaces the previous selection. His second request therefore switched the feed instead of adding one.

```javascript
function subscribeToParticipantVideo(streamId, userId) {
  const signalingWs = signalingConnections.get(streamId);
  if (!signalingWs) return;

  signalingWs.send(JSON.stringify({
    msg_type: 28, // VIDEO_SUBSCRIPTION_REQ
    user_id: userId,
    subscribe: true,
    timestamp: Date.now()
  }));
}
```

Calling this function again with another `userId` moves the feed to that person.